Moving a TypeScript client from the simple streaming loop to the reference custom tool loop of Claude Managed Agents (beta) changes the signatures of your own two functions. Both the tool runner and the approval prompt must now be able to quit partway when the loop cancels them. For that purpose, each gains an `AbortSignal` parameter and should stop once it aborts:

```typescript
// simple loop
callTool(name, input);
approvedByUser(name, input);
// reference loop
callTool(name, input, signal);
approvedByUser(name, input, signal);
```